**I set my Claude Tag Bundle credential's host to `*.example.com`, figuring that takes care of everything. Why isn't it sent to `example.com`?**

The wildcard form leaves out the bare domain. In the `allowed_hosts` field of a Claude Tag Bundle credential, an entry made of `*.` plus a domain matches the hosts beneath that domain, such as `api.example.com`, and excludes the domain itself. List both when you need both:

```json
{ "allowed_hosts": ["example.com", "*.example.com"] }
```

Each entry is either a plain hostname or the `*.` form. The Claude API's beta Create Bundle Credential endpoint accepts between 1 and 100 entries, so the list can never be empty.